Kwame maintains a scheduling tool for a community theater and wants Claude to use it. He is stuck on an early decision: should the connector live on a server somewhere, run on each volunteer's laptop, or show controls in the chat?

The `build-mcp-server` skill of the MCP Server Dev plugin, found in the Claude plugin marketplace, makes a recommendation on this point. In the second phase of its five-phase workflow, after questioning the use case, it recommends a deployment model for the MCP (Model Context Protocol) server from five options: remote HTTP, elicitation, MCP app, MCPB, and local stdio. An MCP app is a server with embedded UI widgets, and an MCPB is an installable bundle of a local stdio server and its runtime. Kwame gets the recommendation by running `/mcp-server-dev:build-mcp-server` and describing his scheduling tool.